**Is it safe to nil-check `output_config` on any Ruby beta message?**

*My code does `if message.output_config` without looking at the role, since user turns just give `nil`.*

They gave `nil` before the upgrade. From Claude Ruby SDK v2 on (API version `2026-10-21`), `output_config` and `clear_at` are defined only on `BetaSystemMessageParam`, the beta class for system messages. Calling either one on a user or assistant message raises a `NoMethodError`. Narrow the list to system messages before reading them:

```ruby
system_messages = messages.grep(Anthropic::Beta::BetaSystemMessageParam)
configs = system_messages.map(&:output_config)
```